**No test report came out of my async tool loop run. What are the usual culprits?**

Look at how the Python tutorial program ended; two cases have a known next step. If it printed `Claude stopped early: max_tokens`, the response stopped at the token limit and the loop ended. Raise the value in the loop's Messages API request and run the program again:

```python
response = client.messages.create(
    model="claude-opus-5-6",
    max_tokens=1024,  # raise this
    tools=tools,
    messages=messages,
)
```

If it exited with a 400 error instead, take the error's message and look it up in the documented list of async tool errors. A short pause is not a fault, since the stand-in `run_tests` tool sleeps for 10 seconds.